**Swapped the model name to a Claude one in my OpenAI client and left the rest alone. What else has to change?**

With an official OpenAI SDK, the model name is one of three required edits for Anthropic's compatibility layer:

1. Set the base URL to the Claude API, `https://api.anthropic.com/v1/`.
2. Use a Developer API key from the Claude Console in place of your OpenAI key.
3. Name a Claude model, such as `claude-opus-5-6`.

A fourth step depends on the kind of key you hold. When it is a personal or service account key scoped to the organization, each request must also carry the `anthropic-workspace-id` header. Setting that header as a default on the client covers every call.